A PDF, a CSV or an Office file can serve as reference material while someone works in Google Docs, Sheets or Slides: once it is dropped into the sidebar, Claude reads it together with the file that is open. Context from the person's other tools arrives in the same sidebar through connectors. Both features belong to Claude for Google Workspace, which is in beta.